# Troubleshooting: 400 Error "is bound to a different conversation"

**Symptom.** A Claude API request that sends earlier thinking blocks back is rejected with a 400 error saying that a block `is bound to a different conversation`.

**Meaning.** The request failed the prefix check, which the API reference calls the conversation check. A block's prefix is everything before it: `system`, `tools`, and earlier messages. A model with preserved thinking stores a fingerprint of that prefix in the block's `signature`. The error can appear when the content now in front of the block no longer matches that record.

**Where to expect it.** Claude Fable 5.2, Claude Mythos 5.2, Claude Mythos 5.1, Claude Opus 5.6, and Claude Sonnet 5.6 answer a failed check with a 400 error when `prefix_mismatch_behavior` is unset, outside the Message Batches API.

**Likely causes.** Small edits are enough, so look for these:

* A tool description was reworded, even by a single word.
* An earlier message was changed, inserted, moved, or deleted. Its role makes no difference.
* Text that comes before a thinking block inside the block's own message was altered.
* The system prompt was rebuilt, for example with a new date.

**Recovery.** Send `prefix_mismatch_behavior: "drop_block"` on the later requests of the affected conversation. The setting lives at `thinking.block_binding.prefix_mismatch_behavior` and needs the beta header `thinking-binding-controls-2026-08-01`. The API then drops the invalid blocks and the request succeeds. Because the setting applies only to the request that carries it, and the blocks stay invalid while the change is in place, keep sending it for that conversation.

**What to avoid.** Dropping thinking has a cost, so don't enable `"drop_block"` across every conversation to make the errors disappear. Fix the code that edited the prefix.